To set a complete position on AI/ML training rights in SaaS contracts, a team answers seven questions. The first two concern grants: explicit training grants, and implicit grants via privacy-policy incorporation. Next come the anonymization standard and competitive contamination. The last three are opt-out scope and durability, output ownership and the downstream regulatory chain. This list of dimensions belongs to the cold-start interview that configures the commercial-legal plugin in Anthropic's claude-for-legal repository.